Lucía, a backend engineer at a language school, suspects that her service is still processing media from Zoom classes that have already ended. She has no easy way to see which sessions the service thinks are live.

The media subscription and gating step of the RTMS 5-Minute Preflight Runbook addresses both problems. The runbook belongs to the partner-built Zoom plugin in anthropics/knowledge-work-plugins and covers Zoom RTMS, a backend-first media ingestion. It asks for three things: the requested media types should match the processing path, media packets for inactive sessions should be rejected or ignored, and a pipeline status endpoint should be exposed for observability. Together these avoid silent packet handling when the lifecycle is not active.

Lucía should drop packets for ended sessions and add a status endpoint; the runbook's own probes use `GET /api/pipeline/status`.